**Q: A while back the Claude desktop app asked if Claude could use my computer and I said no. Now I want Claude Science to run code on it. Am I stuck with that answer?**

You can reverse it. Open **Settings > Desktop app** and turn on **Allow Claude access to this computer**. That setting is the fix when you declined the request earlier.

For anyone seeing the question now: when the desktop app asks whether Claude can use your computer, select **Allow for 30 days** to let Claude Science (beta) run code there. If code still doesn't run on the computer, look above the message box for a notice such as **Can't reach** or **Code can't run on this computer yet**.